**Am I right that the Linear connector lets Claude create and edit projects, and isn't limited to reading them?**

Yes. The Linear connector in the Claude marketplace lists four project tools, and two of them are named for making changes: `create_project` and `update_project`. The remaining pair, `list_projects` and `get_project`, are the list and get counterparts. Issues follow the same naming pattern in this connector, with `list_issues`, `get_issue`, `create_issue` and `update_issue`, so projects and issues both have list, get, create and update tools on the connector's tool list.